**Code review: "our request builder never edits history"**

The pull request below targets Claude Opus 5.5 on the Claude API, a model with preserved thinking. On such models, the `signature` of each `thinking` block records the `system` prompt, the `tools` and all earlier messages, and the API requires a match when the block is replayed. The author claimed that no preserved-thinking migration was needed. The Python function uses the app's own helpers:

```python
def build_request(conv):
    return {
        "system": SYSTEM_PROMPT,               # constant
        "tools": fetch_current_mcp_tools(),    # called on every turn
        "messages": conv.history + [conv.new_turn],
    }
```

**Comment 1.** The author applied the right test. Migration matters only for a harness that changes earlier turns, the system prompt or the tool list between requests, and a harness that touches none of the three has nothing to migrate. The `messages` line appends and the `system` line is constant, so both look clean.

**Comment 2.** The test also covers indirect changes, and the `tools` line fails it. This MCP tool list is unpinned: if the server exposes a different set on turn 6 than on turn 5, the compared content has changed although nothing in this function looks like an edit.

**Comment 3.** Two more indirect paths need checking before approval. Some messages in `conv.history` reference URLs, and the bytes behind a URL can change. Requests also pass through a proxy, which can alter what was built here.

**Comment 4.** The author asked what happens on a mismatch. Where the API enforces the check, the request fails with a 400 error by default. Opting in to `drop_block` would remove the error by discarding the mismatched reasoning silently, which hides the edit without repairing it.

**Verdict:** changes requested. The claim of "nothing to migrate" does not yet hold.